**Q: Lindo AI extension for Claude: how many tools, and what are they called?**

Ten. The Claude marketplace listing for Lindo AI, a website builder platform for agencies, names these tools in this order:

1. `create_website`
2. `create_page`
3. `create_blog`
4. `publish_blog`
5. `list_websites`
6. `create_client`
7. `list_clients`
8. `assign_website`
9. `generate_magic_link`
10. `allocate_credits`

The first five deal with websites, pages and blog posts. The remaining five cover clients, website assignment, magic login links and credits, which the listing says you can manage without leaving the Claude conversation.